**How to put an agent on a schedule, following the launch-your-agent skill**

Q5 of the founder interview in Anthropic's launch-your-agent skill for Claude Code covers cadence on Claude Managed Agents. A founder who answers "When I ask" needs only plain sessions, each created and then given a kickoff, the event that starts the work. Answers such as "nightly", "weekly" or "Every Monday at 7" call for a scheduled deployment, which the skill prepares with these steps.

1. **Compare the frequency with the lookback.** The lookback is the window of data that each run covers. A daily run over a 14-day lookback produces mostly repeated content every time. The skill resolves such a mismatch on the spot with one question: a shorter window, a less frequent run, or a memory store that tracks what has already been reported.
2. **Record the schedule.** The cron line and timezone go verbatim into the build sheet, the record of the interview's configuration decisions. The warning about the 1–3am DST (daylight saving time) window comes up only if the founder picks a time inside it.
3. **Write reusable text with relative dates.** A deployment replays the same `initial_events` on every run, so the kickoff text and system prompt say "today" or "the last N days as of this run" and never a literal date.
4. **Run ad-hoc sessions first.** Scheduled work still starts as manually created sessions, graded against the rubric, the list of checks that defines a good result.
5. **Create the deployment last.** Once a session has passed the rubric, the deployment is set up with a cron `expression`, an IANA `timezone`, and `initial_events` that carry the kickoff.
6. **Test it by hand.** The manual `run` endpoint fires the deployment instantly, and the guide advises using it before trusting the cron.